OneDrive appears under Microsoft 365, next to SharePoint, in the search strategies of Tribe AI's Brand Voice plugin. The strategies note that shared OneDrive folders may contain working drafts of brand materials. Two OneDrive searches are suggested for the discover-brand skill: "brand" files in shared OneDrive folders, and a "style guide" that has been shared with the organization.